**I've been poking around the Claude app on my phone trying to hook up my Function account and I'm getting nowhere. What am I missing?**

The phone is the problem: initial setup of the Function Health connector cannot be completed from the Claude Mobile app. Use Claude.ai or the Claude Desktop App instead. For an individual Claude user, the steps are:

1. Go to Settings > Connectors.
2. Find "Function Health".
3. Click "Connect".
4. Follow the instructions to log in with your Function credentials.

Check your eligibility as well. The connector is intended for Function members and is available to Claude Pro, Max, and Ultra users in the United States.